A graduate student building a server for her lab's instruments has thirty tools and plans more. She searches for the maximum number the protocol permits, expecting an error once she crosses it.

The tool-design reference of the `build-mcp-server` skill (`mcp-server-dev` plugin, anthropics/claude-plugins-official) explains that the ceiling on MCP tool count is not a hard protocol limit. It describes the matter as context-window economics. Every tool schema is tokens that Claude spends every turn, and thirty tools with rich schemas can eat 3–5k tokens before the conversation even starts.

Her question is therefore about token cost. The same reference advises auditing servers of 15–30 tools for near-duplicates that could merge, and switching to search + execute at 30+ tools, with the option of keeping the top 3–5 as dedicated tools. She plans that switch before adding anything.